`SDKChatMessageType_To_Individual` marks a private chat message in the Zoom Windows Meeting SDK. The chat example in the Zoom plugin from Anthropic's knowledge-work-plugins repository uses it inside `sendPrivateMessage`, a function that takes the recipient's user ID as an `unsigned int`. That ID is passed to `SetReceiver` on the `IChatMsgInfoBuilder`, and the type is passed to `SetMessageType`, after which the message is built and sent like any other.

```cpp
void sendPrivateMessage(unsigned int userId, const wchar_t* message) {
    if (!g_chatController) return;

    IChatMsgInfoBuilder* builder = g_chatController->GetChatMessageBuilder();
    if (!builder) return;

    builder->SetContent(message);
    builder->SetReceiver(userId);  // Specific user ID
    builder->SetMessageType(SDKChatMessageType_To_Individual);

    IChatMsgInfo* msgInfo = builder->Build();
    if (msgInfo) {
        SDKError err = g_chatController->SendChatMsgTo(msgInfo);
        if (err == SDKERR_SUCCESS) {
            std::cout << "Private message sent" << std::endl;
        }
    }
}
```